**The `client` naming convention in claude-quickstarts**

`client` is the required variable name for Anthropic SDK client instances in every project of the anthropics/claude-quickstarts GitHub repository. The rule comes from the repository's CLAUDE.md development guide, which lists it among the conventions for all quickstarts. It covers source files, and it covers code snippets in READMEs and guides in the same way.

TypeScript:

```typescript
const client = new Anthropic();
```

Python:

```python
client = Anthropic()
```